Having finished reviewing a new demand for company records, a junior in-house lawyer named Wei asks what should happen next. He is unsure whether to tell employees to preserve documents, open a new file, or fold the demand into a case already under way.

The subpoena-triage skill in Anthropic's claude-for-legal repository (litigation-legal plugin) ends with a handoff step, and each handoff has its own condition:

- `/legal-hold --issue` if a legal hold is not in place.
- `/matter-intake` if materiality warrants it.
- `/matter-briefing [slug]` if it is a party subpoena in an existing matter, meaning the company is itself a party to litigation it is already tracking.

Wei checks each condition. The skill reads legal hold status and related matters from the plugin's matter log, `matters/_log.yaml`, which bears on the first and third handoffs.